A dog groomer has just had two weeks of promotional posts queued in HubSpot. He isn't sure whether he must press a button each day, or whether he can still fix a price if it changes before Friday's post.

The canva-creator skill in Anthropic's small-business plugin has Claude answer both questions once staging is done. Its HubSpot staging reference gives the wording: "Posts are scheduled and will publish automatically. You can cancel or edit any post in HubSpot before the send time."

The groomer has nothing to trigger, because each post goes out by itself at its scheduled time. Changes remain possible, but they are made in HubSpot and only before that post's send time. The skill always stages posts with the status `"SCHEDULED"` rather than `"PUBLISHED"`, which is why they wait in the queue.